Which reference to open depends on the layer in question when a Swift app uses the beta Claude for Foundation Models package. Questions about the underlying Messages API, which carries the app's requests to Claude, are answered by the Claude API reference. Questions about the framework side belong in Apple's Foundation Models documentation. That side includes the two Apple types in this line, which passes a client-side tool conforming to `Tool` to a session:

```swift
let session = LanguageModelSession(model: model, tools: [FindRestaurantsTool()])
```

Besides `Tool` and `LanguageModelSession`, Apple's documentation also covers `Transcript` and `@Generable`.